Twenty US states had comprehensive privacy laws either in force or imminent as of May 2026, given by abbreviation as CA (CCPA/CPRA), VA, CO, CT, UT, IA, IN, TN, MT, OR, TX, FL, DE, NH, NJ, KY, MD, MN, NE and RI. Because more states join each year, effective dates and new additions should be checked on the IAPP state law tracker. The list and that advice come from the Privacy Currency Watch, a reference file in the privacy-legal plugin of Anthropic's claude-for-legal repository.